"Too big" can mean two things for a Claude API request, and each meaning has its own status code. Input may exceed the context window of the model, in which case the API answers 400 `invalid_request_error` with `prompt is too long`. Alternatively, the body of the request may pass the maximum size, or the image data in it may be too large; that outcome is 413 Request Too Large, error type `request_too_large`.